**Pull request description: add Amazon Bedrock as a second route to Claude Mythos 5.2**

*Why.* Our service reaches Claude Mythos 5.2 only through the Claude API. This change lets a deployment select Amazon Bedrock (bedrock-runtime) instead.

*What changes.* The model ID was a single constant. It is now looked up by platform, because Bedrock names the model differently:

```python
DEFAULT_ID = "claude-mythos-5-2"
OVERRIDES = {"bedrock-runtime": "global.anthropic.claude-mythos-5-2"}

def mythos_id(platform):
    return OVERRIDES.get(platform, DEFAULT_ID)
```

The platform keys are our own labels. One override is enough: the Claude API, Microsoft Foundry, Claude Models on Google Cloud (Google managed) and Claude Models on Google Cloud (Anthropic managed) all take the unprefixed `claude-mythos-5-2`. Bedrock alone, of the five platforms, uses the form beginning with `global.anthropic.`.

*What does not change.* Choosing Bedrock is not a way around the access rule. Claude Mythos 5.2 is restricted to organizations verified through one of Anthropic's verification programs, whichever platform carries the request. Teams that reuse this library without verification should target Claude Fable 5.2, which is the same model with matching specifications and prices.

*Lifecycle note for reviewers.* I added a comment beside the constants with the model's dates. Claude Mythos 5.2 was released on November 9, 2026, its status is "Active (verification required)", and it will be retired no sooner than November 9, 2027. That date is the earliest possibility and not a scheduled shutdown, so the code contains no automatic cutoff.

*Testing.* Unit tests assert the prefixed ID for Bedrock and the plain ID for each of the other four platform labels.